**I turned on the Proactive style in Claude Code expecting the approval prompts to go away, but they still pop up. Is it broken?**

Nothing is broken. The Proactive output style changes how Claude handles routine decisions, making reasonable assumptions where it would otherwise ask you, but it leaves your permission mode untouched. In Claude Code, the permission mode is what determines which tool calls run without asking you first. Since selecting Proactive doesn't alter that mode, permission prompts show up exactly as they did before you switched styles. The prompts follow the permission mode, not the output style.